The tres-report-create skill in the TRES Finance plugin for Claude Code describes two failures that surface after a trigger. If the trigger returns 200 but the report shows `status: ERROR` ("must select exactly one …" or "required …"), the generator needs an extra filter: find the argument with `introspect`, fetch valid values from its list query (such as `assetClass` or `internalAccount`), add exactly what is required and re-trigger. If the report stays `IN_PROGRESS` indefinitely, a data prerequisite such as a commit snapshot is missing, so Claude tells the user what is missing and suggests an alternative report.